Ines maintains a billing service written in Go and asks Claude to add a library her company hosts itself, `go.example.com/mylib`. On her laptop the download works. In her Claude Code cloud session, `go get` stops with `unrecognized import path`, and she starts to suspect a typo in the import.

The import path may be fine. Her session runs in an Anthropic-hosted cloud environment with **Limited** network access, the level at which sessions reach package registries and other allowlisted domains. There, `go get` can fail for a module on a less common host. Another error with the same cause reads `The egress proxy does not look this Go module up`.

The remedy is to have Go skip the Go module proxy: add the host to the environment's **Allowed domains** field and to Go's `GOPRIVATE` variable. Go skips `sum.golang.org` verification for those hosts, so list only trusted ones.